**Q: My connector is declared in `.mcp.json`, but the litigation-legal integration check marked it ⚪ instead of ✓. I'm guessing that being listed in the config isn't enough to earn the checkmark?**

Your guess is right. When probing integrations, the `cold-start-interview` skill in the litigation-legal plugin from anthropics/claude-for-legal tells Claude to report ✓ only if an MCP (Model Context Protocol) tool call actually succeeded. A connector that is configured but untested should be marked ⚪, along with a one-line how-to for confirming it.

The skill explicitly forbids reporting ✓ based on `.mcp.json` declarations alone, because that "misleads users into thinking something is wired up when it isn't." A ⚪ therefore means the connector hasn't been verified by a successful call yet.